**Finding a just-triggered TRES Finance report**

To locate the report that an export has just requested, look up the latest single row carrying the same name that the trigger used. The existence check needs only three fields:

```graphql
query($name: String, $ordering: String, $limit: Int) {
  report(name: $name, ordering: $ordering, limit: $limit) {
    results { id name status }
  }
}
```

The variables are the exact `exportName`, `ordering` of `"-created_at"` and `limit` of `1`. Later polling keeps those arguments and widens the selection to `id name status link reportSize exportFormat createdAt`. Both lookups come from the TRES Finance plugin's `tres-report-create` skill for Claude Code.